**Q: How does payroll-prep get hours out of Gusto when companies track time in different ways?**

The payroll-prep skill in Anthropic's small-business plugin calls `list_time_records` for the pay period and reads the `source` field before anything else. That field has three values. `native` returns shifts with clock-in, clock-out and breaks. `third_party` returns timesheets from the company's time-tracking partner. `none` means Gusto holds no hours for the company, so an uploaded spreadsheet supplies them instead. For a third-party timesheet, `get_time_sheet` gives the per-day line items for any one of them. That tool refuses native shift ids, so it cannot be used to look up a shift from a `native` result.